**`GET /v1/user_profiles/{id}` and EFS status**

`GET /v1/user_profiles/{id}` retrieves one user profile on Claude Platform. For a platform that offers Enterprise Frontier Safeguards (EFS) to its customers, the retrieved profile carries that customer's EFS status in the `programs.efs` field, which C# and Go spell `Programs.Efs`. The API reference covers the field as `user_profile_efs_program` on `user_profiles`.

```
GET /v1/user_profiles/{id}
```